A department chair worries that splitting a geography lesson into three levels will quietly give struggling students an easier goal. He asks how an adapted plan would show otherwise.

The social studies teacher plan template in Anthropic's `k12-lesson-differentiation` skill addresses this in its first two sections. Learning Objective carries one objective, identical across all tiers and preserved from the teacher's original lesson.

Differentiation Overview follows as one short paragraph of at most 3 sentences. It covers the approach, the source complexity entry point, the primary scaffold type and the essential question, which is preserved across tiers. Standards mentioned there are cited by code plus a gist of at most 10 words, because the target standard already appears verbatim in the plan's header. The chair can therefore confirm in a few lines that the goal and the central question are shared by every group.